**`Text` props ignored by VS Code and the terminal**

`Text` is an element in the tree that a Claude Code mod's `ui.render` hook returns; a mod is a plugin with a hooks module. Some of its props have no effect in certain apps. The VS Code extension ignores four of them, `size`, `mono`, `tabular`, and `hover`, and draws the `Text` as if they had been left out. The terminal also ignores three of those four: `size`, `mono`, and `tabular`.